`cache_control` placed on the final block of a Claude API prompt makes the whole prompt, closing question included, part of the cache key. When that question differs on each request, no two keys match. Every request writes a distinct prompt cache entry, and none of those entries is ever read. The fragment below shows the mistake. The marker belongs on the shared block instead.

```json
"messages": [{"role": "user", "content": [
  {"type": "text", "text": "<shared context>"},
  {"type": "text", "text": "<varying question>", "cache_control": {"type": "ephemeral"}}
]}]
```